In a non-interactive `claude -p` run, stderr is where to look when telemetry stops reaching your backend because the export header script failed. Interactive Claude Code sessions report that failure once as a terminal notification reading `otelHeadersHelper failed; telemetry is not being exported.`, but `-p` mode prints this for the same `otelHeadersHelper` problem:

```text
otelHeadersHelper failed (OpenTelemetry export headers unavailable): <error>
```